**Q: Our PAC script has careful per-host rules. Does the Claude Code engine inside Claude Desktop apply them to each request?**

No. In Claude Desktop on 3P, the agent (the Claude Code engine that runs sessions in the Claude and Code tabs) uses a single proxy: the one resolved for your inference endpoint. Inference, the agent's remote MCP connections, and, in Code sessions, its web fetches and plugin installs all go through it. Per-host PAC (proxy auto-configuration) rules are not re-evaluated inside the agent.

GitHub gets special handling. For a local Code session, the app does ask the PAC script about GitHub's hosts, and it adds GitHub hosts that the script sends direct to `NO_PROXY`, following the rule defined for the `egressProxyPacUrl` key.